**`thinking: {"type": "adaptive"}` on Claude 4.5 and earlier**

Adaptive thinking, requested in the Claude API with `thinking: {"type": "adaptive"}`, is rejected by models that support only extended thinking, which are Claude 4.5 and earlier models. The response is a 400 `invalid_request_error` with this message:

```text
adaptive thinking is not supported on this model
```

These models take the extended thinking form instead, `thinking: {"type": "enabled", "budget_tokens": N}`, where `N` stands for the number of tokens that you supply.